**Never touched Docker volumes before, sorry. I have to rescue one agent session's files from our Compose install of self-hosted Claude Managed Agents ahead of starting the sandboxes. Where do I begin?**

Begin by listing the `/workspace` volumes, which carry the label `cma-server.workspace=true`:

```bash
docker volume ls --filter label=cma-server.workspace=true
```

Each name follows `<project>-ws-<session-id>`, so it gives you both values for the next command. That command confirms that the volume exists with `docker volume inspect`, then mounts it read-only and writes its contents to a `.tar` file:

```bash
project=<project>
session=<session-id>
docker volume inspect "$project-ws-$session" >/dev/null &&
docker run --rm --pull never --user 0 --entrypoint tar \
  --mount "type=volume,source=$project-ws-$session,target=/workspace,readonly" \
  "$project-sandbox" -C /workspace -cf - . > "workspace-$session.tar"
```

An agent wrote those files, so treat them as untrusted.